**Questions and Answers: Who Benefits from Inscribe's Claude-Powered Tools?**

Inscribe uses Claude to run AI Risk Agents, which automate fraud detection, document verification and risk analysis for banks and fintechs. The answers below follow Anthropic's case study of the company.

**What changes for a person applying for a financial product?**
The case study says end users get faster application processing and potentially greater access to financial services.

**How could access widen?**
Inscribe's tools reduce reliance on traditional credit metrics, and the case study says this expands access to financial products for underserved populations. CTO and co-founder Conor Burke described it as work in progress: "We're working towards increased fairness in financial services, opening doors for thin-file, unbanked, and credit-invisible individuals who are creditworthy but often overlooked."

**What do financial institutions gain?**
With less manual review, they can offer more cost-effective products and better customer experiences, according to the case study.

**Is there a concrete client result?**
There is one client example. A representative of a leading fintech client said that Inscribe's AI Risk Agents raised its loan application processing capacity by 70 times with no added headcount. The 70x increase in output belongs to that one client.

**What was Inscribe planning next?**
When the case study was written, the company planned to expand its suite of AI Risk Agents to automate and improve fraud, credit and compliance workflows. Burke named mass adoption of AI in financial services as the goal.